MCP write access is a setting in Toffu, a marketing plugin on the Claude marketplace, that determines whether any writes are allowed. All writes are off until a workspace owner or admin turns the setting on in Toffu. Enabling it does not remove every control: budget limits enforced on the server side apply to every apply, meaning every call to `apply_change` or `apply_write` that runs a stored proposal.